**Could you trace the moves after a cost search on a difficult eval finds its first passing Claude configuration? I lose track of where it ends.**

Take the replay of a measured frontier-hard migration. The search covers cells, each a Claude model tier at one effort level, and its incumbent was the entry tier at medium effort. A pass means stepping down a tier, so the walk goes to the mid tier's low-effort cell, a probe the real program never ran. If that cell fails the quality floor, the walk steps right to the mid tier's medium cell. The real program did run that one: it cost less than the incumbent but failed badly. The walk stops there, because the mid tier's high cell is priced above the incumbent.